An engineer opens an OpenTelemetry trace of a Claude application and finds no sign of the client tools that the tool runner executed. If only API tracing (tracing from the Claude API) is enabled, that absence is expected. The same gap affects self-hosted sandbox tools and other SDK requests such as uploading files. Setting up SDK tracing, which comes from the Anthropic SDK, makes all of this client-side work visible, and it can run alongside API tracing.